**Reading drawings during inquiry intake**

The customer-inquiry-intake skill in Anthropic's Claude for Manufacturing plugin states its principle for engineering drawings in one line: "Drawings are read, never inferred from." When a drawing arrives as an image with no dimensional text, the skill tells Claude to extract what is visible and mark the line for human review.

Tolerances, the permitted variation on a dimension, get the firmest rule. Claude is told never to infer one from the feature type, from what is typical, or from the other dimensions on the print. The contract that governs `specs` entries rejects any entry with no source reference, and the downstream `quote-build` skill blocks on it. The skill's reasoning is that an unsourced tolerance is an inference, and inferences get priced and then contractually committed to.

A general tolerance printed on the drawing is a different matter. If the print says "Unspecified tolerances ±0.005 in", applying that note to a feature with no callout of its own counts as reading the drawing. The note is cited beside the feature, and the basis is recorded like this:

```
reading_basis: general_note
```

The skill also treats the revision as a drawing fact. When neither the drawing nor the RFQ (request for quote) gives a revision, that gap becomes a row in the missing register, the list of fields nobody stated, because the quote must say which revision it is priced to. The expected origin is the title block. A pending change is handled in the same register. A customer remark such as "engineering mentioned a possible change to the port thread" is recorded as a risk to the revision being quoted, with the customer's own words cited. Both rows go into the questions sent to the customer.